**Retiring a search tool halfway through a research task**

A research agent has gathered enough material and should now write without searching further. Sending the next request without the search tool in `tools` looks like the simple fix, but on Claude Sonnet 5.6 that omission is treated as an edit to earlier turns. The request may go through without an error, and Claude Sonnet 5.6 might still issue search calls. The way to end access mid-conversation is a `tool_removal` block, which is in beta.